A founder of a two-person software shop in Lisbon keeps hearing other developers mention an Anthropic event in San Francisco. She wants to know what kind of gathering it was and whether it was meant for people like her.

The event is Code w/ Claude, Anthropic's annual developer conference. Anthropic's recap, dated May 12, 2026, says the San Francisco 2026 edition was held that week and brought together developers, engineers, and founders, so founders were part of its audience. It lasted two days, and the program combined keynotes, breakout sessions, and workshops with the teams building Claude. Because the conference is annual, the San Francisco 2026 gathering was one edition in a yearly series, and the recap concerns two products, Claude Code and the Claude Platform.